**Lab Exercise: Tracing a Wrong Phone Number in a Claude Support Chatbot (Python)**

*Setup.* A car insurance chatbot built on Claude reads its prompt pieces from `config.py`. One of them, shortened here, carries general company facts inside `<static_context>` tags:

```python
STATIC_GREETINGS_AND_GENERAL = """
<static_context>
Acme Auto Insurance: Your Trusted Companion on the Road
...
Acme Insurance offers the following products:
- Car insurance
- Electric car insurance
- Two-wheeler insurance

Business hours: Monday-Friday, 9 AM - 5 PM EST
Customer service number: 1-800-123-4567
</static_context>
"""
```

A tester asks how to reach Acme by phone, and the reply contains a number that differs from the one above.

*Question 1: which metric failed?* Response accuracy did. It compares general company and product information in a reply with the information Claude was given in context, and its target is 100 percent. Response relevance is a different measurement: it rates whether the reply addressed what the customer asked, has a target of 90 percent or above, and can be scored in bulk with LLM-based grading. This reply was on point yet incorrect.

*Question 2: where do you look first?* Open `STATIC_GREETINGS_AND_GENERAL`, because it holds the company description, product list, business hours and customer service number. Coverage details live in their own blocks, `STATIC_CAR_INSURANCE` and `STATIC_ELECTRIC_CAR_INSURANCE`, which use the same tags.

*Question 3: why was the search short?* The prompt was written in subsections, one task at a time, beginning with "Greeting and general guidance". For each task, the author defined the parts Claude needs in order to do it well. A prompt assembled this way is easier to debug, since one part can be adjusted quickly while the others stay as they are.